To make a code reviewer better over time, a team can draw on its own history: past incidents and reverts (merged changes that had to be undone) become the material for an eval, short for evaluation. Anthropic put this method on the list of announced topics for its November 18, 2026 webinar, "How the Claude Code team does code review."